`beta.messages.toolRunner` in the Anthropic TypeScript SDK accepts a browser toolset driver directly in its `tools` array. Construct the driver with its options, pass it as `tools: [browser]`, iterate over the runner with `for await`, and close the browser in a `finally` block. Below, `MyBrowser`, `examplePolicy` and `backend` are the developer's own code, because the SDK ships no driver and no URL policy.

```ts
import Anthropic from '@anthropic-ai/sdk';
import { MyBrowser, examplePolicy } from './my-browser';

const browser = new MyBrowser(backend, { urlPolicy: examplePolicy(['example.com', 'iana.org']) });
try {
  const runner = new Anthropic().beta.messages.toolRunner({
    model: 'claude-sonnet-5-6',
    max_tokens: 1024,
    tools: [browser],
    messages: [{ role: 'user', content: 'Open example.com and tell me the page heading.' }],
  });
  for await (const message of runner) console.log(message);
} finally {
  await browser.close();
}
```